Pinned is the area at the top of the sidebar that holds pins in the new look in Claude, a beta layout for the web and Claude Desktop rolling out gradually on Free, Pro, Max and Ultra plans. To pin a chat, hover over it, click the three-dot menu "···" and select "Pin." To pin a connector app, hover over Library, click "+" and select "Pin to sidebar." Some Free accounts don't have the "+", and health and banking apps can't be pinned yet.